An API integration developer approves the same vendor servers in Claude Code every morning, because her **Yes** at the network prompt allows a host for the session. She would like them cleared in advance.

Claude Code's Bash sandboxing, which limits the websites and servers (hosts) that Claude's shell commands can connect to, accepts a list of hosts allowed ahead of time. She puts them in `sandbox.network.allowedDomains` in `~/.claude/settings.json`:

```json
{
  "sandbox": {
    "network": {
      "allowedDomains": ["example.com", "*.example.com"]
    }
  }
}
```

The two entries do different jobs. `example.com` matches only that host, while `*.example.com` matches subdomains such as `www.example.com`. She keeps the list narrow and leaves out broad hosts such as `github.com`, since a command can send anything it reads to a host she allows.